Quarterly updates at a small venture fund come back from the drafting agent with dates in three different styles. The Python developer wants the formatting rules in place before the agent's first session on Claude Managed Agents, without someone correcting it each quarter.

A memory store (beta) holds text documents that persist across sessions, and it can be pre-loaded before any agent runs. The first call creates the store, and the optional second call seeds it with one memory at a path:

```python
store = client.beta.memory_stores.create(
    name="User Preferences",
    description="Per-user preferences and project context.",
)

client.beta.memory_stores.memories.create(
    store.id,
    path="/formatting_standards.md",
    content="All reports use GAAP formatting. Dates are ISO-8601...",
)
```

A single memory may not exceed 100 kB, about 25k tokens, so a longer style guide has to be split across several paths. The `store.id` value is later used to attach the store to a session.